**Q: I'm about to fold a subagent using the single-agent-loop-kit, but my eval doesn't cover everything the change touches. Can the agent go ahead anyway?**

A: Not on its own. Before folding a subagent into the main agent, the fold step in Anthropic's single-agent-loop-kit has the agent read the "Break map" in `PLAN.md` for the rows this kind of change can cause. If the change touches a chain or a break that has no eval task, the agent stops and says so. The two gaps are then handled differently. A chain must have its task before the change is made. A gap in the break map is the person's call, so you decide about that one. The kit's reasoning: "A change measured on an eval that cannot see its chains has not been measured."